Two sessions from one nightly schedule on a single date can be expected behavior in the Claude Managed Agents beta. If the scheduled deployment's local time falls in the hour that repeats when clocks go back, it fires on both occurrences. The reverse happens when clocks jump ahead: a slot like 2 AM never appears that day, so no run starts. Moving the job out of the 1-3 AM local window, or switching the schedule to UTC, prevents both outcomes of this daylight saving (DST) edge.